At noon a developer ships a shorter system prompt for a pet-supply shop's Claude assistant, and by mid-afternoon she wants to see whether token use dropped. Her daily report shows nothing after last midnight.

For same-day tokens, Claude Platform's legacy report `GET /v1/organizations/usage_report/messages` is the right choice, called over raw HTTP with `bucket_width=1h` or `bucket_width=1m`. It lags by about 30 minutes, whereas data for the beta Usage and Cost Analytics endpoints typically lands within 4 hours and can take 24.

Two timing rules matter. A bucket appears only after it ends, so the hour in progress is missing with `1h`. With `1d`, the report stops at the last UTC midnight, which explains her empty afternoon. Repeated polling should stay at about once a minute. Console organizations and Claude Models on Google Cloud (Anthropic managed) have this report, and Claude Platform on AWS does not.